**Design note: adopting Claude Opus 5.6 for a multilingual code-explanation tool**

*Goal.* Our tool takes source files and screenshots of error dialogs, then explains the problem in the engineer's own language.

*Fit.* The workload needs coding skill, image processing, multilingual ability and long-context handling. Current Claude models excel at all four, and also at reasoning and honesty. We propose Claude Opus 5.6 (`claude-opus-5-6`) on the Claude API, the recommended starting point for most workloads. It offers a 1M-token context window and up to 128K tokens of output.

*Cost.* The base price is $4 per MTok of input and $20 per MTok of output, where MTok means one million tokens. These two figures aren't the full price list. Batch discounts and prompt caching rates appear in the complete pricing on Anthropic's Pricing page, and we will take those numbers from there before finalizing the budget.

*Lifetime.* Retirement of Claude Opus 5.6 is set for not sooner than December 21, 2027. Every Claude model has its lifecycle status and retirement commitment listed on Anthropic's Model deprecations page, so we will review that page during planning cycles.

*Open questions.* Anything we can't resolve ourselves goes to Anthropic's support team (https://support.claude.com/). The Discord community (https://www.anthropic.com/discord) is a second place to ask.

*Stakeholder trial.* Managers who simply want to experience Claude in conversation can chat with it at https://claude.ai.